Permission modes in Claude in Chrome control what Claude can access and do in the browser. There are three: Manually approve (Manual), Automatically approve (Auto), and Skip all approvals (Skip). A user selects one by clicking the drop-down menu on the chat input, which appears in the extension side panel and in Claude Desktop. The modes are part of a multi-layered permission system in Claude in Chrome, which is available on paid plans.